To make debugging easier, a developer at a seed distributor wants her Claude prompt checker to return its match details with each decision. She is considering gzip to keep the reply small.

Inference hooks, the Claude Enterprise-only feature that calls this AI security server, allows the details but not the compression. Unknown fields in the verdict body are ignored, so her own keys can sit beside `action`:

```json
{
  "action": "allow",
  "rules_checked": 14
}
```

The response body must be uncompressed, and Anthropic reads at most 64 KiB of it. An oversized body is a webhook failure, which hands the decision to the organization's failure handling setting, so the extras need to stay small. Anthropic also doesn't follow redirects, so the configured URL must answer directly, and it ignores cookies.